**"I never set up threads, so thread caveats don't apply to me"**

*I read that server-side fallback behaves differently on message threads. My code only uses the SDK's beta tool runner, so I skipped that part. Safe?*

The caveat does reach you. The SDK's beta tool runner uses a message thread by default, so your app is on a thread even though you didn't create one yourself. On a thread, the Claude API might skip a fallback model when server-side fallback (a Messages API beta) handles a refused request. Don't assume that every model in your `fallbacks` list will be tried. Check `usage.iterations` for a `fallback_message` entry to see whether a fallback model ran, and keep handling for responses whose `stop_reason` is `refusal`.